Kwame runs an inventory agent that looks up warehouse stock reports. He wants old reports gone from the conversation, but he doesn't want every trace of the lookup erased along with them.

The `clear_tool_uses` edit of context editing, a beta feature of the Claude API, handles both concerns. It removes older tool results and leaves a short placeholder in their place, so the model still knows the call happened. In the Python SDK, with `MODEL`, `TOOLS` and `messages` defined by his app:

```python
r = client.beta.messages.create(
    model=MODEL,
    max_tokens=2048,
    tools=TOOLS,
    messages=messages,
    betas=["context-management-2025-06-27"],
    context_management={
        "edits": [
            {
                "type": "clear_tool_uses_20250919",
                "trigger": {"type": "input_tokens", "value": 150_000},
                "keep": {"type": "tool_uses", "value": 1},
            },
        ]
    },
)
```

Clearing starts once the conversation crosses the trigger. Every clear invalidates the prompt cache from the edited point forward.